An online bookshop tags incoming customer emails as "refund," "shipping," or "other." The team had told its previous model not to reason before answering, since the labels are simple. After they changed the model ID to `claude-opus-5-6`, the Messages API calls failed with a 400 error:

```text
"thinking.type.disabled" is not supported for this model. Use "thinking.type.adaptive" and to minimize thinking, set "output_config.effort" to "low".
```

The cause is `thinking: {"type": "disabled"}` in the request. Thinking can't be disabled on Claude Opus 5.6. The error message names both repairs: change the type to `"adaptive"` (omitting `thinking` also works), and set `output_config.effort`, the setting that controls how much the model thinks, to `"low"` to minimize thinking.

```json
{
  "model": "claude-opus-5-6",
  "max_tokens": 16000,
  "thinking": { "type": "adaptive" },
  "output_config": { "effort": "low" },
  "messages": [{ "role": "user", "content": "Label this email: ..." }]
}
```